Seating two hundred wedding guests is mostly shuffling names, yet one poor early decision spoils the whole chart. An event-planning startup runs this job as an agent on Claude Managed Agents and wants it to get a strategy from a more capable model along the way.

Managed Agents supports an advisor, in beta: a second model that the session can consult mid-turn. It is configured on the agent itself, not as a tool definition. The developer places this setting inside the agent's `multiagent` block, with `model` naming the advisor, here Claude Opus 5.5:

```json
"advisor": {"type": "enabled", "model": "claude-opus-5-5"}
```

The startup had hoped to limit the number of consultations here too, but the setting accepts no `max_uses`, `max_tokens` or `caching` options. Those belong to the Messages API's `advisor_20260301` tool.